**`for event in stream`: printing a stop reason in Python**

`for event in stream` iterates over the events of a streamed Claude Messages API response opened with `client.messages.stream` in the Anthropic Python SDK. To print why generation ended, the loop skips everything except `message_delta`, the only event that provides `stop_reason`, and prints the value when it is set.

```python
client = anthropic.Anthropic()

with client.messages.stream(
    model="claude-opus-5-6",
    max_tokens=1024,
    messages=[{"role": "user", "content": "Hello!"}],
) as stream:
    for event in stream:
        if event.type == "message_delta":
            stop_reason = event.delta.stop_reason
            if stop_reason:
                print(f"Stream ended with: {stop_reason}")
```